**Q: We run Claude Platform on AWS. I figured I'd create an Admin API key like Console customers do and use it for usage and cost reporting. Correct?**

No. On Claude Platform on AWS, requests to the Usage and Cost Analytics API (beta) authenticate with the cloud platform's own credentials. The same rule holds for Claude Models on Google Cloud (Anthropic managed): that platform's credentials are what the requests use.

The credentials you have in mind apply elsewhere. Admin API credentials, such as a Console Admin API key, are how Claude Console organizations call this API, and keys with the `read:analytics` scope are how Claude Enterprise organizations call it. On these two cloud platforms, the platform's credentials take their place.